**Q: Naming convention for action templates in the email-agent demo?**

Use a specific verb-noun-context format. That is the recommendation in the v2 actions design of the email-agent demo in anthropics/claude-agent-sdk-demos, where an action template is a TypeScript file defining a one-click operation for the chat interface. Three examples of the pattern are:

- `forward-bugs-to-engineering`
- `archive-old-newsletters`
- `summarize-ceo-weekly-updates`

Each name begins with a verb (forward, archive, summarize), identifies the thing being acted on, and adds context such as the destination team, the age of the messages or the sender. Template files live in `agent/custom_scripts/actions/`, for example `forward-bugs-to-engineering.ts`.